**Quoting a client for tagging a photo archive**

A freelancer has to quote a fixed fee for captioning a regional newspaper's photo archive with Claude. Her notes hold only base input and output rates, yet the job could run in bulk and reuses the same long style guide on each request, so those two numbers may not describe the real bill.

The Claude Platform Pricing page, at platform.claude.com/docs/en/about-claude/pricing, holds the full price list, and that list includes batch discounts and prompt caching rates.

For Claude Fable 5, base prices are $10 per million tokens (MTok) of input and $50 per MTok of output. The Batch API takes 50% off both. A 5m cache write costs $12.50 per MTok, a 1h cache write $20, and a cache read $1. Cache read pricing differs by model, so she should look up the rate again if she quotes a different Claude model.